A job may have finished on your server, yet the Claude Messages API still treats its tool call as running so long as `messages` lacks the final result that ends it. The call entered that state at the start, when the result sent right after it was a `tool_result` block with `status: "running"`. A call that begins with such a running result is what async tools call an async call. The feature works on select models, Claude Haiku 5.5 included.